Access Transparency being on isn't the same as Access Transparency recording. In the organization that carries Enterprise Frontier Safeguards (EFS) customer traffic, this Compliance API record of Anthropic personnel's data access can lag activation by up to 2 hours, and access in that window might get no record. A workspace created with EFS on has the feature on before its first request, yet the same delay can apply. The rule spans Claude Platform, Claude Platform on AWS, and Claude Models on Google Cloud (Anthropic managed).